**Q: I thought Code Review always took `REVIEW.md` from the default branch. We maintain a long-lived release branch and want different review rules there. Impossible?**

It's possible. When a pull request targets a non-default branch that a ruleset protects, Claude Code's Code Review reads `REVIEW.md` from that base branch. It reads the root file, the files the root file includes, and most subdirectory `REVIEW.md` files.

The protection must be a ruleset, because a classic branch protection rule doesn't count on non-default branches. Turn on **Restrict updates**, or turn on **Require a pull request before merging** with at least one required approval and also dismiss approvals on a new push or require approval of the last push. Merge your rules into the release branch first, since a pull request's own changes are never read.